A property-management firm's platform team keeps its encryption keys in Google Cloud and would like the new internal lease-summary assistant to follow the same habit. They aren't sure whether that is required or where the key goes.

With Enterprise Frontier Safeguards (EFS), in beta on Claude Models on Google Cloud (Anthropic managed), a customer-managed key is a choice. A workspace that has none uses an Anthropic-managed key. To bring your own, the organization needs customer-managed keys turned on. Create the key in Google Cloud KMS, open the Claude Console's Data retention page with **Organization** selected at the top, and register the key under **Encryption keys**.

The storage bucket gets a key of its own when it is created. Use a different key for the workspace. Attaching a key to a workspace is permanent.